**The 30-day sandbox window in Claude Managed Agents**

Thirty days after a sandbox is created, its saved state is gone, however busy the session was in between. A session resumed past that point keeps its conversation history, which lasts until someone deletes it, but gets a fresh sandbox, so important results belong in outputs. Within the window, a `user.message` brings an idle session back with its files, installed packages and filesystem intact. Claude Managed Agents calls this mechanism, triggered each time a session goes idle, checkpointing and resume.